**Why an idle Claude Code session checks in after 30 minutes**

A Claude Code session can sit idle because its goal is stuck behind background work that takes a long time. Rather than staying quiet until the user comes back, it checks in automatically once 30 minutes have passed, with later check-ins at 1 hour and 2 hours. That schedule belongs to the `/goal` command, and it was introduced in version 2.1.236 on August 19, 2026.